**Plugin paths with spaces and failing hooks**

A plugin path with a space in it breaks a shell-form hook that uses `${CLAUDE_PLUGIN_ROOT}` without quotes. Claude Code 2.1.281 made two changes around plugin hooks. Errors about a failed plugin hook now say which plugin is the offender. The missing quotes around the variable now trigger a warning from the validation command:

```bash
claude plugin validate
```